Locksmith apprentices ask questions in Tendai's training app, and his handler assumes every Claude response holds an answer to display. A teammate also left behind retry code written during an early preview. Both need attention now that the app is changing models.

`/claude-api migrate` addresses the two together in its refusal-handling step. It is a subcommand of the `claude-api` Agent Skill, which comes with Claude Code and gives Claude current API reference material. The migration adds a check for `stop_reason: "refusal"` ahead of the code that reads response content, so the app looks for a refused request first. It also updates fallback code that was written against earlier preview shapes.

```text
/claude-api migrate this project to the latest Claude Opus model
```